Bridgewater Associates, according to Anthropic's September 2023 announcement, seeks to uncover the cause-and-effect linkages that drive global markets. To reveal those relationships, the asset management firm's analysts spend significant time understanding and systematically stress testing hypotheses, often in code. They create charts and tables to test hypotheses, synthesize findings and share their research. Bridgewater's team was working with Claude on Amazon Bedrock to make that process more efficient and scalable.